**Which Claude API route checks a telemetry destination?**

An organization that wants to see whether one of its telemetry destinations accepts a span sends a POST request to that destination's path with `/test` appended. Written out in full, the route is `/v1/organizations/telemetry_destinations/{destination_id}/test`. The Claude API reference lists this operation among its beta organization endpoints, under the name Test a Telemetry Destination.